On October 7, 2026, a single pass over 370 repository tasks ended with 317 of them passing the repositories' own tests, a rate of 85.7%. On the same Anthropic internal agentic-coding benchmark, Claude Opus 5.5 working alone at `medium`, its default effort, solved 86.6% of attempts. The single-pass result was produced by the released version of Claude Fable 5.1, with no advisor, at its default effort of `high`.